**Creating and editing a user template in Zoom Contact Center**

An integration that wants a new user template in Zoom Contact Center sends a POST request, operation `createAUserTemplate`:

```
POST /contact_center/users/templates
```

Checking which templates already exist is a GET to that path, operation `ListUserTemplates`. To work with one template, the integration uses `/contact_center/users/templates/{templateId}`. GET fetches it as `Getanusertemplate`, PATCH changes it as `updateAUserTemplate`, and DELETE removes it as `deleteAUserTemplate`.